**Our plugin mirror uses too many read requests**

*Every hour we pull all plugin zips from the Claude Enterprise Plugins API into a folder, keeping the server's file names. How would you trim it?*

Stop fetching versions you already hold. A version's files never change, and each download counts toward the limit on read requests, so one download per version is enough. To discover new ones, watch each plugin's `served_version_id` and `latest_version_id`. When either value is unfamiliar, call `GET /v1/organizations/plugins/{plugin_id}/versions` and download only the versions you lack.

Change the naming as well. The `Content-Disposition` file name is derived from the plugin's name and isn't unique. Build the name from the plugin ID and version ID, such as `{plugin_id}_{version_id}.zip`, which also shows what the folder already contains.